`computed-figures.md`, shared across Anthropic's Claude for Manufacturing plugin, states its core rule this way: "Every count, total, ratio, percentage and "N of M" in user-facing output is produced by code run over the data in this session, and printed from that result. A number is never retyped, rounded from memory, or paraphrased." The rule applies to every skill in the plugin that reports a number, and it ties each figure to a computation made in the current session.